**Q: New to Claude Code permissions. I added a `Read` deny rule for some files, so I'd expect the `/diff` pane not to show them either. True?**

True. The diff mod behaves like the built-in panel here: files under a `Read` deny rule are left out of the pane and counted as read-denied. Files whose rules can't be checked are also left out, but they are counted as not shown.

The pane's ask feature, which sends a file's hunks with your next prompt as context, has a limit of its own. It attaches the files of the repository shown. For a file that may lie elsewhere, it says that the file can't be attached.